Priya maintains an add-on to the Model Context Protocol (MCP) and has found a typo-level bug plus a small improvement that breaks nothing. She assumes she must write a formal proposal and wait for the protocol's core maintainers before shipping.

She does not. SEP-2133, the MCP extensions proposal created 2025-01-21 with status Final, makes extensions (optional additions beyond the core protocol) evolve independently of the core. A new version of an extension MAY be published without core maintainer review. Minor updates, bug fixes and non-breaking enhancements need no new SEP, the protocol's formal proposal document. The extension repository maintainers manage those changes, so Priya takes her fix to them.

A breaking change is different: it MUST use a new extension identifier, such as `io.modelcontextprotocol/oauth-client-credentials-v2`. SEP-2133 records the design as accepted, and the current MCP specification holds the authoritative requirements.